"Turn off the porch light" is six words at most, but a smart-home assistant built on the Claude API pays for far more input than that. Ahead of every command go a long set of instructions, the current time and definitions for controlling every device type the company sells.

That leading block is the prefix: the system prompt plus the tool schemas. When estimating input cost from code, ask three things about it.

1. **Size.** How large is the system prompt, and how many tokens do the tool schemas take?
2. **Dynamic values.** Is anything that changes per request, such as a timestamp or request ID, interpolated into the system prompt or schemas? Here the current time is such a value.
3. **Need.** Does every request require every tool? A lighting command may have no use for the sprinkler schema.

Record the answers in the cost profile before ranking fixes.